An organization that wants its own AWS key to protect Claude data should first look at the Claude Console sidebar. The label **Account managed by AWS** means that the organization follows the CMEK instructions for Claude Platform on AWS. Without that label, an administrator creates a key in AWS KMS, writes a key policy that lets Anthropic use it, and starts using it in Claude Platform or Claude Enterprise. That procedure is the standard setup of customer-managed encryption keys (CMEK) with AWS KMS.